**What a non-fork subagent leaves out (Claude Agent SDK)**

A non-fork subagent, one that starts fresh rather than inheriting the parent conversation, is missing three things from its context. It does not get the parent's full conversation history. It does not get the parent's system prompt. It also lacks preloaded skill content, except for skills named in `AgentDefinition.skills`. The Python example preloads one skill under a placeholder name.

```python
from claude_agent_sdk import AgentDefinition

agent = AgentDefinition(
    description="Checks code style.",
    prompt="You check code against style rules.",
    skills=["my-skill"],
)
```